A freelance brand strategist is preparing voice guidelines for a young bakery chain. She has plenty of material for some headings and nothing at all for others, and she wonders whether to leave the blank headings in so the document looks complete.

The guideline template in Tribe AI's Brand Voice plugin for Claude Cowork says to take them out. Its usage notes read: "Omit sections with no data rather than including empty placeholders". The same instruction appears in the introduction at the top of the template.

The template is raw Markdown, meant to be copied and filled in from discovered and analyzed sources, and it is full of bracketed placeholders such as `[term]` and `[list]`. Where the bakery's materials give her nothing for a section, she removes that section entirely and keeps only those she can fill.